# Worked example: an inline plugin marketplace in Claude Code

A team wants to offer its `code-formatter` plugin in Claude Code but has no repository that hosts a marketplace. The plugin's own code lives on GitHub at `acme-corp/code-formatter`. The team declares the marketplace inside `settings.json`, using the `extraKnownMarketplaces` key with a source of type `settings`:

```json
{
  "extraKnownMarketplaces": {
    "team-tools": {
      "source": {
        "source": "settings",
        "name": "team-tools",
        "plugins": [
          {
            "name": "code-formatter",
            "source": {
              "source": "github",
              "repo": "acme-corp/code-formatter"
            }
          }
        ]
      }
    }
  }
}
```

The string `team-tools` appears as both the key and the `name`, because the two have to match. The plugin refers to GitHub because inline plugins must reference an external source, such as GitHub or npm.

Declaring the plugin does not turn it on, so the team also enables it:

```json
{
  "enabledPlugins": {
    "code-formatter@team-tools": true
  }
}
```

Even with both blocks present, installation is not automatic in every case. Whether Claude Code installs a plugin named in `enabledPlugins` depends on the plugin's source and on which settings file enables it.

## Adding a plugin with an authenticated download

Later the team adds a second plugin that has an `archive` source and requires credentials. On that plugin's entry they can set `headers` for fixed values, or `headersHelper` for a command that prints short-lived values. Either field needs Claude Code v2.1.238 or later. If the entry sits in project, local or `--add-dir` settings, Claude Code strips request-routing and client-identity headers such as `Host` from whatever the team sets.